An analysis does not have to be a finished report to get a quality review from Anthropic's Data Analyst plugin. A written description of methodology and findings is accepted, as are charts supplied with the data behind them and SQL queries paired with their results. Markdown files, notebooks and spreadsheets also qualify, and so does a document or report in the conversation. Any of these can be the input to the `/validate-data` command.